Priya is moving a Node.js reporting job from one way of signing in to another. To be safe, she leaves the old setting in place and adds the new one beside it, expecting the library to pick one:

```js
import Anthropic from '@anthropic-ai/sdk';

const client = new Anthropic({
  apiKey: process.env['ANTHROPIC_API_KEY'],
  authToken: token,
});
```

The Anthropic SDK for TypeScript does not choose between them. According to the CLAUDE.md file in the anthropics/anthropic-sdk-typescript repository, the client rejects more than one of five options with a `TypeError`: `apiKey`, `authToken`, `credentials`, `config` and `profile`. Any combination of two or more counts, so `config` with `profile` is rejected just as `apiKey` with `authToken` is. Priya's fix is to decide which option the job should authenticate with, keep that one and delete the other from the constructor call.